**I assumed that adding a gateway credential to Claude Code wipes my claude.ai sign-in. Or does it send both logins to the gateway?**

Neither happens. When a gateway credential variable or `apiKeyHelper` is active, Claude Code leaves a saved claude.ai login on your machine. It just doesn't attach that login to the requests that carry the gateway credential. Those requests go to your organization's LLM gateway with the gateway credential standing in for the subscription login.

There is one setup where the saved login does get used through a gateway: when only `ANTHROPIC_BASE_URL` is set, with no gateway credential and no company sign-in. In that case the claude.ai login is the active credential for the routed requests.